**Checking whether an organization can manage Plugins by API**

The type of organization decides whether API calls for Plugins are an option. A Claude Platform (Claude Console) organization does not qualify. An organization with HIPAA readiness enabled does not qualify either. Access is reserved for Claude Enterprise organizations without that setting. The rule covers the whole Plugins API, so it also applies to `DELETE /v1/organizations/plugins/{plugin_id}`, the endpoint called Delete Plugin.